Compaction is a beta feature of the Claude API that shortens a conversation's history. It takes the older turns and replaces them with a summary, and Claude writes that summary on the server. Because the summarizing happens there, a developer who adopts compaction does not have to build or maintain summarization code. The feature comes in two forms, compaction on demand and compaction at a token threshold.